To dictate prompts to Claude Code by speaking, you need a claude.ai account, and you need to switch dictation on, because it starts out off. Running the `/voice` command saves the configuration for you. What it writes is the `voice` object, which both enables dictation and chooses the behavior of the dictation key. You can also add `voice` yourself to a user, project, local, or managed settings file.